**Adding sign-in routing rules in Claude for Government**

*How do I add a rule sending people to the right organization? If two rules fit someone, I figure the more specific one applies. Also, can I go by group?*

As a tenant administrator, open **Identity and access** and find **Sign-in routing**. Choose who the rule covers and which organization they go to, then select **Add rule**.

Position decides the outcome when several rules fit. Claude for Government runs the rules top to bottom and the first match wins, so a person covered by two rules lands in the organization named by the higher one.

Routing people by group is possible, but it requires directory sync, which brings in users and groups from your identity provider.